`handleOAuthCallback(code, state)` is the example function that the Zoom plugin's Marketplace Publishing & ISV Guide uses to store tokens in a multi-tenant Zoom app. It exchanges the authorization code for tokens, looks up the account info with the access token, and upserts (inserts or updates) the installation row, so an account that is already installed has its tokens updated.

```javascript
const tokens = await exchangeCodeForTokens(code);
const accountInfo = await getAccountInfo(tokens.access_token);

await db.query(`
  INSERT INTO zoom_installations 
  (account_id, access_token, refresh_token, token_expires_at)
  VALUES ($1, $2, $3, $4)
  ON CONFLICT (account_id) 
  DO UPDATE SET 
    access_token = $2,
    refresh_token = $3,
    token_expires_at = $4
`, [
  accountInfo.account_id,
  tokens.access_token,
  tokens.refresh_token,
  new Date(Date.now() + tokens.expires_in * 1000)
]);
```